**Q: First time logging in to Claude Code and my browser never popped up. Do I have to select that long sign-in link by hand?**

You don't. Press the `c` key. Claude Code 2.1.10, released January 17, 2026, added `c` as a keyboard shortcut that copies the OAuth URL, which is the sign-in link used during login.

The shortcut was made for exactly this situation: the browser doesn't open automatically during login. After pressing `c`, paste the copied URL into a browser yourself and carry on signing in. Should the key have no effect, your installation may be older than 2.1.10, and `claude --version` will show which release you have.